The `-fast` model IDs are how fast mode, the higher output rate for supported Claude models, works on Claude in Microsoft Foundry. Claude Fable 5.2 uses `claude-fable-5-2-fast`, Claude Mythos 5.2 uses `claude-mythos-5-2-fast`, and Claude Opus 5.5 uses `claude-opus-5-5-fast`. On this platform the deployment sets the speed. A fast mode request goes to a deployment of one of these models and leaves out the `speed` parameter.